**The connectors are missing, with no error**

A product manager named Isabel asks why she can't find GitHub or web search among the connectors in the Claude add-in in Word. Her admin, who manages Claude for Microsoft 365 from the Enterprise Admin Console, looks for an error message and finds none.

The add-in doesn't use the built-in "Microsoft 365", "Web search", and "GitHub" MCP servers. Members don't see any server that the add-in doesn't use, and neither the add-in nor the console says why it is left out. When no server at all is usable, the add-in's "Connectors" menu is missing or says "No connectors available".

For other missing servers, the admin opens "Managed MCP servers" on the Connectors page under Desktop 3P and checks each server's "Transport", "URL", "Headers", "Tool policy", "Headers helper script", and "OAuth" settings against what the add-in needs.